**Telling Anthropic skills from custom skills in a session**

The `type` value separates the two kinds of skill shown in the example Managed Agents session. An Anthropic skill appears as `{"skill_id": "xlsx", "type": "anthropic", "version": "1"}`. A custom skill carries `type: "custom"`, with a `skill_id` such as `skill_011CZkZFNu9hAbo3jZPRgTmx` and its own `version`. These entries are found in the `agent.skills` array of the example response from Get Session, the beta Claude API endpoint `GET /v1/sessions/{session_id}`.